A task that cuts across several packages or subsystems, such as one touching both `packages/api/` and `packages/web/` in a monorepo, calls for access to every file. It does not require every package's instructions up front: subdirectory CLAUDE.md files can arrive on demand, with just the root file present at launch. Claude Code behaves this way when you run `claude` from the repository root.